**`--callback-port` for MCP sign-in**

`--callback-port` sets the local port that Claude Code uses during MCP sign-in. It should be used when the provider accepts only one port. The advice came with Claude Code 2.1.341 (December 9, 2026), the release that changed how MCP sign-in picks its local port.